Lena maintains a nightly job that pulls the members who asked for each connector in her company's Claude Enterprise organization. The job logs only HTTP status numbers, so when a 400 appears she cannot tell one cause from another.

The List Connector Request Requesters endpoint of the beta Connectors API has one specific error code: `too_many_connector_requests`, sent with HTTP status 400. The code sits in the response body at `error.details.error_code`, so her job should parse the body and log that field next to the status.

A 400 will not always be this error. An `organization_id` value that is neither a UUID nor an `org_`-prefixed ID also returns 400, and the general HTTP errors that any method can return apply here too. The endpoint needs the `anthropic-beta: ce-connectors-2026-09-16` header and is closed to organizations with HIPAA readiness enabled.